**Q: My agent runs a CLI in its sandbox that reads an API key from an env var. Won't the agent be able to print the key?**

With an `environment_variable` vault credential in Claude Managed Agents (beta), the agent never sees the secret value. The credential is keyed by `secret_name`, which is the environment variable's name. The sandbox holds only an opaque placeholder. When the agent makes an outbound request, the real secret replaces the placeholder at egress, as the request leaves.

This type suits CLIs, SDKs and direct API calls that authenticate through an environment variable. One condition applies: the client must send the secret value verbatim in an outbound request, so check how your CLI uses the key first. These credentials are not yet supported with self-hosted sandboxes.